While building a bot that fixes failing tests in a mobile game's codebase, an engineer assumes that the program calling Claude runs in the same sandbox as the test suite, and draws her architecture plan that way. Claude Managed Agents splits the two. The Container is an isolated compute instance where the agent's tools execute: bash commands, file operations and code. The agent loop, meaning Claude together with its tool calls, runs elsewhere, on Anthropic's orchestration layer. That layer acts on the container through tool calls. When the bot runs the tests or edits a source file, the tool call comes from the orchestration layer and the work happens in the container. Her corrected plan treats the container as a tool execution workspace, provisioned from an environment template, with the loop outside it.